**Q: Bug in a big existing codebase, lots of edge cases. `high` or `xhigh` in Claude Code?**

That description matches `high`. Among Claude Code's effort levels, which trade token spend against capability, `high` suits work where verification matters or edge cases are likely, and fixing a bug in an existing codebase is a typical example.

Move to `xhigh` when you want deeper reasoning and accept higher token spend for it. Check that your model offers the level first: Fable models, Opus 4.7 and later, Sonnet 5 and later, and Haiku 5.5 support `xhigh`, while Opus 4.6 and Sonnet 4.6 don't. If you set `xhigh` on Opus 4.6, Claude Code runs it as `high`.